Ingrid writes grant evaluations for a foundation. Getting a strong draft from Claude takes her many rounds: first the scoring method, then the reference material, then the checks the draft missed. The final version is good, but reaching it through messages alone is slow.

Skills in Claude can raise output to a quality that is difficult to achieve through prompting alone. A skill packages complete reference libraries, validation frameworks, quality standards and proven methodologies together. That built-in expertise produces results that would otherwise require extensive explanation and rounds of prompting.

Ingrid gathers her scoring method, her references and her quality checks, describes the evaluation task to Claude, and asks it to create a skill. Later requests for a grant evaluation can load the whole package. Skills need Code execution and file creation turned on, because they run in Claude's secure sandboxed computing environment.